`go get github.com/anthropics/anthropic-sdk-go/v2` installs the Anthropic Go SDK, the library through which Go 1.25+ programs call the Claude API. After the install, the same path goes into an import statement:

```go
import (
	"github.com/anthropics/anthropic-sdk-go/v2" // imported as anthropic
)
```

Although the path ends in `anthropic-sdk-go/v2`, the package name used in code is `anthropic`. Calls therefore read as `anthropic.NewClient()` or `anthropic.NewTextBlock("What is a quaternion?")`.